# A Bash deny rule can block more than Bash in Claude Code

A permission rule that denies Bash in Claude Code can reach a second tool, Monitor, because both of them run code. Someone who finds Monitor refused should therefore look for a rule that denies Bash. The denial appears as `Permission to use Monitor has been denied: it runs code as Bash does, and a rule denies Bash.`